**Claude Enterprise Plugins API: what operations does it cover?**

The Plugins API for Claude Enterprise handles the core work of running an organization's plugins from your own tools. An admin can list the plugins that exist in the organization. Publishing is covered too, for both new plugins and new versions of existing ones. Which version members get is a choice the admin makes through the API, and so is who can use each plugin. Beyond those four tasks, the API can also download a version's files for review and check a Git marketplace's contents before you connect it. The API is generally available to eligible Claude Enterprise organizations.